`Google Cloud credentials expired or invalid` replaced generic wording in Claude Code v2.1.273. Before that version, a 401 from Google Cloud's Agent Platform showed `Please run /login` or `Failed to authenticate`. That generic advice can't refresh Google Cloud credentials. The specific message points instead to the actual credential, such as the application default sign-in or the key file in `GOOGLE_APPLICATION_CREDENTIALS`, with a hint that varies by setup.